**Auth for Managed Agents Send Events on Google Cloud (Anthropic managed): do I put my Anthropic API key in the bearer header?**

Anthropic's curl example for this beta endpoint on Google Cloud (Anthropic managed) uses a Google access token in place of an Anthropic API key. The header is still `Authorization: Bearer`, but the token comes from the `gcloud` CLI:

```bash
-H "Authorization: Bearer $(gcloud auth application-default print-access-token)"
```

The shell runs the `gcloud` command inside `$(...)` and inserts the printed token, which is why the header needs double quotes. The request goes to `claude.googleapis.com` and also carries `Content-Type: application/json`, `anthropic-version: 2026-10-21` and `anthropic-beta: managed-agents-2026-04-01`. By comparison, the Claude API example sends `Authorization: Bearer $ANTHROPIC_API_KEY`.